It is a marketing assistant's first week, and his team has just added an advertising plugin to Claude. He does not yet know what it can do, how to pick the right ad account, or how files fit in.

The Ads by Markifact plugin includes a component for this stage, named `getting-started`. It teaches how to use the Markifact plugin to discover and run marketing operations, how to select connections and accounts, and how to work with files. Its stated purpose is onboarding or guidance on the plugin's workflow, so it suits a newcomer like him as well as a colleague who only wants guidance on how the workflow goes. Running paid ads across platforms belongs to the plugin's other component, `ads`.